An engineer maintains an internal page that summarizes his company's Claude setup. A team lead objects to one line: the page shows a feature as off, yet she is sure it is on in her own workspace.

The line comes from `access_transparency_enabled`, returned by the Compliance API endpoint for effective organization settings:

```
GET /v1/compliance/organizations/{organization_id}/settings
```

Both of them can be right. This flag tells whether Access Transparency is on for the whole organization. When it is false, Access Transparency can still be on for individual workspaces, so the engineer should label the line as organization-wide.

He can count on the line being there. Although the endpoint omits many settings that administrators cannot change, the Access Transparency setting and the HIPAA compliance setting are always included in the response.